Anthropic wants to know how well its monitoring systems spot vulnerabilities, and it wants a continuous reading of how effective its safeguards are. It also wants to find any universal jailbreak, a generalized technique that draws policy-violating responses from a model regardless of the prompt, in deployed systems that carry ASL-3 protections. External testing toward these three aims is organized as the Model Safety Bug Bounty Program, an ongoing program on HackerOne.